**Which clients should I rule out before storing their keys as vault environment variables?**

Rule out, or at least test, anything that works with the secret locally. With an `environment_variable` credential in Claude Managed Agents (beta), the sandbox holds an opaque placeholder, and the true value is substituted only at egress. Two kinds of client run into trouble:

- Clients that compute a request signature from the secret, with AWS SigV4 as an example. They sign using the placeholder, so the signature is invalid.
- Clients that validate the credential's format at startup. They inspect the placeholder and might reject it.

The first failure follows from how signing works, while the second depends on the client's check. Clients that pass the value along verbatim in an outbound request, in a location enabled by `injection_location`, are the suitable ones.